**Turning on the GitHub link restriction for a Claude organization**

Restricting the GitHub organizations and personal accounts that can be linked to a Claude organization takes a deliberate step, because the setting that does this in Claude Code on the web starts in the off state. A Team or Enterprise Owner who wants the restriction has to switch it on. The place to do so, according to Anthropic's December 1, 2026 changelog entry, is Organization settings > Git providers.